# Design Note: Separating the Loop from the Tools in a Claude API Application

A Python application that gives Claude tools through the Claude API has two jobs: keeping the conversation going and running whichever tool Claude names. This design keeps them in different functions.

## The loop

The loop calls Claude repeatedly until Claude stops requesting tools, which means a final response is ready for the user. All the helpers below are application code.

```python
def run_conversation(messages):
    while True:
        response = chat(messages, tools=[get_current_datetime_schema])
        add_assistant_message(messages, response)
        print(text_from_message(response))

        if response.stop_reason != "tool_use":
            break

        tool_results = run_tools(response)
        add_user_message(messages, tool_results)

    return messages
```

The loop passes the tool schema to Claude but calls no tool implementation directly. Execution is delegated to `run_tools`, which goes through the tool requests in the response.

## The handoff

Each request arrives as a tool use block, which exposes a `name`, an `input` and an `id`. The first two say what to run and with which arguments, so `run_tools` passes them along as `run_tool(tool_request.name, tool_request.input)`. The `id` is kept for labelling the result.

## The router

A routing function maps tool names to implementations:

```python
def run_tool(tool_name, tool_input):
    if tool_name == "get_current_datetime":
        return get_current_datetime(**tool_input)
    elif tool_name == "another_tool":
        return another_tool(**tool_input)
```

The `**tool_input` syntax unpacks the input into keyword arguments for the matching function. Supporting one more implementation means adding one more `elif` branch, so new tools can be added without modifying the core conversation logic.